The feature named per-message effort lets a Claude Messages API conversation switch effort levels midway. A `role: "system"` message with empty `content` carries the new level in `output_config.effort`, and the request's top-level value stays the same. The feature is in beta and works on select models only. Each platform publishes its own model list: ten models on the Claude API, eight on Claude Platform on AWS, six on Amazon Bedrock (`bedrock-runtime`), five on Microsoft Foundry (hosted on Azure) and three on Amazon Bedrock.